**Q: I want an agent to critique my docs but I'm nervous it'll edit them. Is writing "never modify files" in the prompt my only option with the Claude Agent SDK?**

You have a stronger option. Subagents in the Claude Agent SDK, the separate agent instances that a main agent spawns for subtasks, can be limited to specific tools, which reduces the risk of unintended actions. A `doc-reviewer` subagent with only the Read and Grep tools can analyze your documentation files but can never accidentally modify them.

In Python, set the limit with the `tools` field:

```python
from claude_agent_sdk import AgentDefinition

agents = {
    "doc-reviewer": AgentDefinition(
        description="Reviews documentation. Use for feedback on docs.",
        prompt="You are a documentation reviewer. Suggest specific improvements.",
        tools=["Read", "Grep"],
    ),
}
```

Pass that dict as `agents` in `ClaudeAgentOptions`.